**Q: I assumed Cmd+Shift+B in Claude Docs was a variant of bold, but it turned my paragraph into a quote. What's going on? And how do I get a code block or a line break?**

Cmd+Shift+B (Ctrl+Shift+B on Windows) is the quote shortcut in Claude Docs, so it did what it's meant to do. Bold is plain Cmd+B (Ctrl+B), without Shift.

For a code block, press Cmd+Option+C on a Mac or Ctrl+Alt+C on Windows. When you want to start a new line while staying within the same block, use Shift+Return on a Mac, or Shift+Enter on Windows.